# Worked example: writing the getAlerts tool in Java with Spring AI

Suppose a Model Context Protocol (MCP) server written in Java with Spring AI's MCP boot starter has to report the weather alerts active in California. The server needs a tool, a function that the language model can call with user approval, which accepts a US state and returns its alerts.

**Step 1: reach the data.** Alerts come from the National Weather Service API. The `WeatherService` class, which holds the server's tools, builds a `RestClient` in its constructor with the API's base URL and default `Accept` and `User-Agent` headers:

```java
this.restClient = RestClient.builder()
	.baseUrl("https://api.weather.gov")
	.defaultHeader("Accept", "application/geo+json")
	.defaultHeader("User-Agent", "WeatherApiClient/1.0 (your@email.com)")
	.build();
```

**Step 2: declare the tool and explain its input.** California could be written several ways, and the tool expects the two-letter code `CA`. The `@ToolParam` annotation records that expectation on the parameter itself, while `@Tool` describes the method as a whole:

```java
@Tool(description = "Get weather alerts for a US state")
public String getAlerts(
    @ToolParam(description = "Two-letter US state code (e.g. CA, NY)") String state
) {
    // query active alerts and format them
}
```

**Step 3: decide what the string contains.** For the active alerts, `getAlerts` returns the event type, the affected area, the severity, a description and safety instructions.

**Step 4: route forecast questions elsewhere.** Wind or temperature at a given coordinate belongs to the server's second tool, `getWeatherForecastByLocation`. Given a latitude and longitude, it returns temperature and unit, wind speed and direction, and a detailed forecast description.